Running everything as organization admin is how a customer-survey analytics team applies its Terraform today, though only the workspace definitions need that much access. The same configuration also holds Managed Agents resources.

On the Claude API, Anthropic's Terraform provider handles this mix with two provider blocks, each given only the access it needs. The default block has no alias and serves every resource lacking a `provider` line. A second, aliased block uses the organization-level profile, and each organization resource or data source names it:

```hcl
resource "anthropic_workspace" "research" {
  provider = anthropic.admin
  name     = "research"
}
```

Here `admin` is the second block's alias. The default block's Managed Agents resources go in the workspace its credential acts in, and that workspace must exist before you plan. A workspace that Terraform creates needs two separate configurations.